"I'll write a script to pretty-print the events," says a new hire at a sheet-music publisher, after an agent transposed a clarinet part into the wrong key. No script is needed yet.

Claude Managed Agents includes a no-code session viewer in the Console. In the sidebar, choose **Managed Agents**, then **Sessions**. Access is limited to Developers and Admins, so the new hire needs one of those roles. It is the place to debug before parsing the event stream yourself.

The viewer brings together a session list, a timeline minimap, a transcript and an Inspector side panel. After finding the bad step, he can point a teammate straight at it by appending a parameter to the session URL:

```
?event={event_id}
```

That deep link is handy in an error report, alongside the Console link to the session.